For check-ins, an event organiser working through Claude has two listed tools: `check_in_create`, named for creating a check-in, and `check_ins_get`, named for getting check-ins. Bundles have three, which are `bundle_create`, `bundle_update` and `bundle_delete`. Both groups are part of the tool list published for Ticket Tailor, the event platform plugin in the Claude marketplace.